# Troubleshooting: 400 error with a Sonnet 5.5 executor and an Opus 4.8 advisor

**Applies to:** the advisor tool in the Claude Messages API (beta, header `advisor-tool-2026-03-01`). The tool lets an executor model, which does the work, consult an advisor model for strategic guidance mid-generation.

**Symptom.** A request containing this fragment fails with a `400 invalid_request_error`, and the error names both models:

```json
{
  "model": "claude-sonnet-5-5",
  "tools": [
    {"type": "advisor_20260301", "name": "advisor", "model": "claude-opus-4-8"}
  ]
}
```

**Cause.** The outer `model` is the executor and the one within the tool definition is the advisor, and the API rejects any combination that isn't a valid pair. Claude Sonnet 5.5 takes advice from eleven models: Claude Mythos and Fable in versions 5.2, 5.1 and 5, Claude Opus 5.6, 5.5 and 5, and Claude Sonnet 5.6 and 5.5. Opus 4.8 and Opus 4.7 are outside that set.

**The reverse direction works.** Sonnet 5.5 can advise an Opus 4.8 or Opus 4.7 (`claude-opus-4-7`) executor. Those two executors accept 13 advisors: the six Mythos and Fable models, Opus 5.6, 5.5, 5, 4.8 and 4.7, plus Sonnet 5.6 and 5.5. They refuse Sonnet 5, Haiku 5.5 and Opus 4.6.

**Fix.** Keep the Sonnet 5.5 executor and change the tool's `model` to an accepted advisor such as `claude-opus-5-5`.

**A change that doesn't help.** Moving the executor to Claude Sonnet 5.6 (`claude-sonnet-5-6`) leaves the error in place. Its ten advisors are the six Mythos and Fable models, Opus 5.6, 5.5 and 5, and Sonnet 5.6 itself, so Opus 4.8, Opus 4.7 and Sonnet 5.5 are all rejected.